# Worked example: a thematic report with the sector-overview skill

Suppose an analyst using the market-researcher agent plugin from Anthropic's anthropics/financial-services repository asks for "thematic research" on AI infrastructure. That phrase is one of the triggers of the `sector-overview` skill; the others are "sector overview", "industry report", "market landscape", "sector analysis" and "industry deep dive".

**Scoping.** Five items are fixed first. The analyst defines the sector or subsector and how narrow it is. For purpose, the choices are client report, internal research, pitch material and idea generation, and the analyst picks idea generation. For depth, a 20-30 page deep dive is chosen over a 5-10 page high-level overview. The angle is a thematic thesis, "AI infrastructure buildout" (the skill's own example), instead of a neutral landscape. For the universe, private companies are included alongside public ones.

**Trends.** In the market overview, the skill directs Claude to set out 3-5 major secular tailwinds (long-running supportive trends), then headwinds and risks, technology disruption vectors, regulatory developments, and M&A activity and consolidation trends.

**Competition.** The competitive dynamics analysis poses three questions. Do these companies compete on price, product, service or distribution? Who is gaining or losing share, and why? How much disruption risk comes from new entrants or adjacent players?

**Implications.** Step 5 asks where the best risk/reward opportunities lie and which thematic bets the sector can express. It lays out the key debates as bull versus bear (optimistic versus pessimistic) arguments and lists catalysts that could change the sector narrative. Under the repository's README, the result is a draft for a qualified professional to review, not an investment recommendation.